**Q: I keep seeing "MCP" in Claude Desktop's settings and help articles. What is it, in plain terms?**

MCP stands for Model Context Protocol. It is an open protocol that lets applications built on large language models (LLM applications) integrate with data sources and tools that live outside the application. An MCP server is the piece that supplies those tools or that data. A local MCP server is one installed on your own computer, and in Claude Desktop the easy way to get one is a desktop extension, a package that installs with a single click. So when Claude Desktop mentions MCP, it is talking about the protocol that connects an LLM application to external tools and data.